A startup building a property-listing writer sets up Claude Platform on AWS in a fresh AWS account. Nothing gets through. Whatever the prompt, each request returns:

```text
Outbound web identity federation is disabled for your account
```

The developer has been rewriting the request code, but the message describes a setting of the AWS account. When all requests to Claude Platform on AWS fail with this text, the fix is a single AWS command that enables outbound web identity federation:

```bash
aws iam enable-outbound-web-identity-federation
```

Run it once for each AWS account. It doesn't need repeating per request or per deployment. If the startup keeps staging and production in separate AWS accounts and both show the error, the command has to be run in each of them.